**Q: I exported `OTEL_METRICS_EXPORTER=otlp` and started Claude Code, but no telemetry shows up. Isn't picking an exporter enough?**

No. Claude Code's OpenTelemetry export also requires `CLAUDE_CODE_ENABLE_TELEMETRY=1`, the switch that enables telemetry collection. The exporter variables only choose how each signal is exported.

`OTEL_METRICS_EXPORTER` accepts `console`, `otlp`, `prometheus` or `none`. `OTEL_LOGS_EXPORTER`, which covers logs and events, accepts `console`, `otlp` or `none`, so Prometheus is available for metrics only. Both variables take a comma-separated list of exporter types, and `none` disables that signal.

```bash
export CLAUDE_CODE_ENABLE_TELEMETRY=1
export OTEL_METRICS_EXPORTER=console,otlp
export OTEL_LOGS_EXPORTER=none
```

This example sends metrics to both the console and OTLP exporters and turns logs off.